**Decision guide: scoping a first Claude Tag rollout in healthcare**

Claude Tag (beta) is Claude working inside Slack as a teammate. This guide draws on Anthropic's September 14, 2026 account of Insight Health, Tennr, and Medallion. At that date Claude Tag was not yet covered by Anthropic's Business Associate Agreement, and the healthcare use Anthropic described stayed in channels and connectors that never touch protected health information (PHI).

**What should be read first?** Anthropic advises reviewing the Claude Tag best practices for healthcare organizations before enabling anything.

**Which channel, and how many?** The advice is to begin with a single one, either an alert channel or a support-engineering channel. All three profiled companies started in engineering, product, ops, or recruiting channels.

**How many connectors?** The three teams started with one or two. For a new rollout, Anthropic suggests connecting GitHub.

**Open threads or direct messages?** Insight Health, Tennr, and Medallion worked in open threads rather than DMs, which let the whole team review the work and pick up context.

**When should access expand?** Anthropic recommends letting the team work with Claude Tag for two weeks before widening the allowlist of approved channels.

**What gave an existing customer confidence?** At Medallion, where Claude Tag answers engineers' questions about payer rules, CTO Armaan Sarkar pointed to three factors: selecting the right PHI-free workstreams, having experts review the answers, and automated validation.